On a profile's first sign-in with the `ant` CLI for the Claude API, the browser asks which workspace to use, preceded by an organization choice if you belong to more than one Claude Console organization. The answer has consequences: a regular sign-in yields a token scoped to that workspace, and resources elsewhere aren't visible to the CLI. When you already know the workspace's ID, you can bypass the picker by supplying it to `ant auth login` through `--workspace-id`.

```bash
ant auth login --workspace-id wrkspc_01...
```